**Q: Two of our plugins have effectively the same files, one stored long ago and one recently, yet their `reach` differs in the Claude Enterprise Plugins API. Isn't that value recomputed on every read?**

No. `reach`, which classifies how far a Plugin's served version reaches, is normally worked out when the version is stored, under the rules in force at that time. An older version can therefore carry a value that the same files wouldn't get now. It can be:

- `null`, meaning not classified.
- `contained`, where the same files stored today would be `privileged`, `remote` or `null`.
- `privileged`, where the same files stored today would be `contained` or `remote`.

The difference runs in both directions, so an old value may be narrower or broader than today's classification.